To get code that determines which of a product's end customers qualify for zero data retention (ZDR), a developer needs the newest Claude Code release with telemetry on, running neither through a cloud platform nor through a Claude apps gateway. Under those conditions, the `claude-api` skill offers a subcommand that writes the eligibility check:

```text
/claude-api customer-zdr-eligibility
```